Mock job interviews in a career-prep app run for dozens of turns, and the engineer wonders whether each new answer forces the whole transcript to be stored again, or whether some marker must be shifted by hand.

With automatic caching on the Claude Messages API, neither happens. One top-level `cache_control` field is enough, because the cache breakpoint (the end of the stored prefix) moves to the last cacheable block of each request.

Suppose the first request holds the system prompt, User(1), Asst(1) and User(2). All of it is written to the cache. The second request reads system through User(2) from the cache and writes only Asst(2) and User(3). The third reads through User(3) and writes Asst(3) and User(4).

No `cache_control` markers need updating as the interview grows. On Amazon Bedrock (`bedrock-runtime`), automatic caching is unavailable and explicit breakpoints are required.